Delete RBAC Group Claude Code Managed Settings, from the beta Claude Code Managed Settings API for Claude Enterprise organizations, can be called with curl as shown below. `$RBAC_GROUP_ID` holds the group's ID, and `$ANTHROPIC_API_KEY` holds an organization-level Admin API key with the `write:claude_code_managed_settings` scope. The `anthropic-version` header is optional, but `anthropic-beta` is required.

```bash
curl https://api.anthropic.com/v1/organizations/claude_code/managed_settings/rbac_groups/$RBAC_GROUP_ID \
    -X DELETE \
    -H 'anthropic-version: 2026-10-21' \
    -H 'anthropic-beta: ce-claude-code-managed-settings-2026-10-06' \
    -H "Authorization: Bearer $ANTHROPIC_API_KEY"
```